**A report comes back with a gap in it**

A subagent summarizes a codebase but says nothing about the test suite, and the coordinator wants that part too. In a Claude Managed Agents (beta) multiagent session, the coordinator can go back to the same subagent and ask. That subagent still has every earlier turn of its conversation. The property behind this is thread persistence: a thread, the context-isolated event stream of one agent, lasts beyond the task that it was first given.